At a 3D-printing service, some agent sessions are waiting on long slicing jobs, and another agent produces a materials report on a timetable. The developer has to leave the current version and asks which of these needs attention.

Before a redeploy from self-hosted Claude Managed Agents 0.20.0 to an older release, the two cases differ.

Sessions that use async tools need action. While 0.20.0 is still running, let each such session finish and then archive it, because its turns can fail on the old release.

Scheduled deployments, such as the one behind the materials report, can stay exactly as they are. They won't run on the old release, though. The report stops arriving until the service upgrades again, so the developer should warn whoever reads it.